**I already gave Claude Code our company CA bundle, and now the SSL error says `INVALID_PURPOSE`. What else can I do on my laptop?**

This code needs your IT team first. When a Claude Code SSL certificate error shows `INVALID_PURPOSE`, ask them to look at the root and intermediate certificates and reissue any that has either of these faults:

- It isn't marked as a certificate authority (CA).
- It doesn't allow server authentication.

Your part comes once the new certificates exist: replace the old copies in your CA bundle with the reissued ones. Avoid working around the wait with `NODE_TLS_REJECT_UNAUTHORIZED=0`, which disables certificate validation entirely.